**"Still running" instead of an answer**

Noor, a QA analyst, asked Claude Code to have a helper trace a flaky test. A minute later she types "what did it find?" and Claude replies only that the work is still going. She wonders whether the findings were lost.

Nothing is lost. The helper is a background subagent, an assistant that works concurrently in its own context window while Noor continues the main conversation. In Claude Code, a background subagent's results reach Claude as a completion notification in a later turn. Claude waits for that notification before reporting the subagent's results. If Noor asks about progress before it arrives, Claude reports that the subagent is still running. She can carry on with other work, and the findings become available once the notification has come in.